A developer at a retail chain builds a spending table that prints each person's name, and it breaks on rows where the name is empty or where no person is listed at all. The rows come from List Effective Spend Limits (`GET /v1/organizations/spend_limits/effective`), a beta Claude API endpoint supported for Claude Enterprise organizations and not for Claude Console ones. Each row's `actor` takes one of two forms. It may be a user in the organization, or a scoped Admin API key acting on the organization's behalf, with type `scoped_api_key_actor` and a `scoped_api_key_id`. For a user, `name` and `email_address` are null when the underlying account is unavailable or deleted. A null name alone does not show deletion, because `deleted` is true only for deleted accounts; the table should check that flag.